A landscaping contractor wants her job-scheduling software to feed into the reports Claude prepares for her, and she wonders what guidance Claude follows when it links up a tool like that. The guidance lives in the build-connector skill, part of Anthropic's Small Business plugin in the GitHub repository anthropics/knowledge-work-plugins. The skill has a reference file, `small-business/skills/build-connector/reference/gotchas.md`, that lists failure modes to avoid when connecting an owner's tools. The file notes that several of these failures are security issues and that the owner will not be thinking about any of them. Each entry explains why the failure matters, and the entries pair a bad approach with a good one. They cover topics such as pasted passwords, excessive access, unbounded requests and connectors that fail silently.